Field surveyors use a tablet app in which a Claude agent catalogs plant sightings over a weak mobile connection. By the fortieth turn, each request carries the whole session again and takes a long time to upload.

Message threads, in beta, fit this case because the server keeps the conversation for a short time and later requests shrink to the new turn. The developer calls the Messages API endpoint `/v1/messages`, includes `thread` in the request, and sends the required beta header `message-threads-2026-08-12`.

The first request contains the full conversation, `system`, `tools`, and this field:

```json
"thread": {"type": "create"}
```

Each later request contains only the new messages, leaves out `system` and `tools`, and points at the previous response `id`:

```json
"thread": {"type": "continue", "previous_message_id": "<previous id>"}
```

The response is the usual message. Message threads are not eligible for zero data retention or HIPAA.